**Q: When someone shares a Claude chat and a visitor opens it without logging in, I figured nothing gets logged because there's no account. True?**

That view is covered. In the Claude Compliance API, sharing a chat is tracked through chat snapshots, and `claude_chat_snapshot_viewed` includes both authenticated views and public, unauthenticated ones. Two more types complete the picture: `claude_chat_snapshot_created` records a user creating or sharing a snapshot, and `claude_chat_snapshot_deleted` records a user deleting or unsharing one.

```
GET /v1/compliance/activities?activity_types[]=claude_chat_snapshot_created&activity_types[]=claude_chat_snapshot_viewed&activity_types[]=claude_chat_snapshot_deleted
```

These differ from `claude_chat_viewed`, the type that records a user viewing a Claude.ai chat conversation.